Three servers at a museum audio-guide company run the checker for Anthropic's access records, and the engineer has been guessing their age from file timestamps.

`axt-verify`, Anthropic's open-source verifier for the Access Transparency transparency log (beta), reports its own release:

```bash
axt-verify version
```

The answer matters because each release rebuilds only the leaf versions, meaning the fixed field layouts of log entries, that existed when it was released. Version `0x01` is rebuilt by every release, and the latest, `0x02`, by `v0.2.0` and later. A server installed today gets the newest release. On an older server whose release is not among those that rebuild the latest leaf version, the engineer upgrades to one that is. If no such release has been published yet, the upgrade happens as soon as one is.